**Adding an allowed host without restarting Claude Desktop**

Whenever a researcher at Gareth's consultancy needed Claude to reach a new data site, Gareth added the host to the allowlist and then messaged the person to quit Claude Desktop and open it again, often in the middle of their work.

The allowlist is the managed configuration key `allowedEgressHosts`, whose older name is `coworkEgressAllowedHosts`. In Claude Desktop v20.3155.1, released 2026-12-24 (it also covers 20.3155.0 from earlier that day), a host added to this list began to work without an app restart. For researchers on that version or later, Gareth adds the host and leaves out the restart message.

The change concerned hosts that an administrator adds. It shipped with that release, so he keeps his old routine for any computer still on an earlier version.